**How to deploy and start the GL Reconciler managed agent**

These steps deploy the GL Reconciler template from the anthropics/financial-services repository as a Managed Agent. The template is the cookbook for `POST /v1/agents`, and it shares its source with the `gl-reconciler` Cowork plugin.

1. Change into the template's directory, `managed-agent-cookbooks/gl-reconciler`. The deploy script is called by a relative path from there.

2. Export three environment variables: the Anthropic API key and the URLs of two MCP connectors, one for the general ledger (GL) and one for the subledger. Both connectors are read-only.

3. Run the deploy script with `gl-reconciler` as its argument.

```bash
export ANTHROPIC_API_KEY=sk-ant-...
export GL_MCP_URL=...           # read-only GL MCP
export SUBLEDGER_MCP_URL=...    # read-only subledger MCP
../../scripts/deploy-managed-agent.sh gl-reconciler
```

4. Start a session by sending a steering event, the message that tells the agent what to work on. The first one names a trade date and an asset-class list. To look again at a single break between the ledgers, send a follow-up event that re-traces it. The file `steering-examples.json` in the template holds examples.

The two MCP connections belong to the orchestrator, the tier that coordinates the other workers. It reaches the read-only GL and subledger MCPs, carries the `Read`, `Grep`, `Glob` and `Agent` tools, and does not handle untrusted documents itself.